`testing.py` supports credential-free tests in the `commerce_common` package of Anthropic's anthropics/commerce-agents repository. It provides scripted stand-ins for two kinds of client call, the streaming call and the `create` call, and it adds a spy memory store. The package's own tests are run with this command:

```bash
pytest commerce-common/tests
```